**Q: In a Zoom app serving many customer accounts, how do I decide which region each customer's data is stored in?**

The Zoom plugin's Marketplace Publishing & ISV Guide (partner-built, in Anthropic's knowledge-work-plugins GitHub repository) handles data residency by reading `data_residency_region` from the account's info and storing the customer's data with a storage client for the matching region. Its example maps US, EU, AU and IN to storage regions and falls back to `us-east-1` when nothing matches.

```javascript
async function getStorageRegion(accountId) {
  const accountInfo = await zoomClient.getAccountInfo(accountId);
  
  const regionMap = {
    'US': 'us-east-1',
    'EU': 'eu-west-1',
    'AU': 'ap-southeast-2',
    'IN': 'ap-south-1'
  };
  
  return regionMap[accountInfo.data_residency_region] || 'us-east-1';
}

async function storeData(accountId, data) {
  const region = await getStorageRegion(accountId);
  const regionalStorage = getStorageClient(region);
  
  await regionalStorage.put(data);
}
```